A tester at a recipe-planning startup files a bug: when she presses stop in the middle of an answer, the half-written reply keeps its blinking cursor forever. The developer's code removes the cursor only when the finished message shows up.

The app previews replies from a Managed Agents session by setting `event_deltas[]` on the Claude API's beta Stream Events endpoint, `GET /v1/sessions/{session_id}/events/stream`. That parameter sends partial content ahead of the final event. A model request that ends early, because of an error or an interrupt, produces no final event, so the code waits for something that never comes.

In that case the request's terminal `span.model_request_end` event closes the preview. The fix is to handle both endings: finish the preview when the final event arrives, and also close any open preview on `span.model_request_end`.